The text editor, code execution and computer use tools must all be on their latest versions when code migrates from Claude Opus 4.1 or earlier to Claude Fable 5.2. The text editor tool carries two further requirements. Its name has to be `str_replace_based_edit_tool`, and any code that uses its `undo_edit` command has to be removed. These steps belong to the oldest group of extra migration steps, and they add to the groups for Claude Opus 4.5, 4.6 and 4.7 or earlier.